**Troubleshooting: which lesson addresses the problem?**

These entries point to lessons in "Claude on Google Cloud", the Claude Academy course on using Claude through Google Cloud's Vertex AI.

**Symptom: you cannot get a first request working.**
Go to "Accessing Claude with the API" and take its first three lessons, on accessing the API, Vertex AI setup and making a request. That module is also the place for questions about multi-turn conversations, system prompts, temperature, response streaming, controlling model output and structured data.

**Symptom: the prompt itself seems weak.**
Review "Prompt engineering techniques". It teaches four techniques: be clear and direct, be specific, structure the prompt with XML tags, and provide examples. The module's quiz, Quiz 3 of 9, takes 5 minutes.

**Symptom: you rewrote a prompt and cannot tell whether it improved.**
Turn to "Prompt evaluation", where an eval means an evaluation of a prompt. Lessons cover a typical eval workflow, generating test datasets, running the eval, and both model based and code based grading.

**Symptom: tool calls break down in your code.**
Work through "Tool use with Claude". The lessons on tool functions, tool schemas, handling message blocks and sending tool results come first, followed by multi-turn conversations with tools and using multiple tools. The batch tool, the text edit tool and the web search tool each have their own lesson.

**Symptom: you found only one lesson on structured data.**
There are two. "Structured data" belongs to the API module, while "Tools for structured data" belongs to the tool use module.